Someone asks a used-car marketplace's agent to rewrite every listing description, and the developer realizes that he doesn't know where such a job would stop.

On a self-hosted Claude Managed Agents server, jobs like this can become workflow runs under dynamic workflows (in beta): the agent writes a script that starts many agents, and the server runs it in the background. By default, one run can start 1,000 agents and can last about a day.

To limit the cost, have clients set a session budget on each session whose agent has workflows. The amount is in cents, so "500" is $5. The budget is not an exact ceiling: when a session reaches it, each running agent finishes its current model request, so a run can spend several times a small budget.